While reviewing a recipe-scaling assistant, an engineer spots that the TypeScript request says nothing about reasoning. He wonders whether the model is answering tricky conversions with reasoning switched off, and whether he has to add a setting.

On the Claude API, reasoning is controlled by the `thinking` parameter. For Claude Opus 5 and later and Claude Sonnet 5 and later, leaving that parameter out entirely results in adaptive thinking, the mode otherwise requested with `thinking: {type: "adaptive"}`. The request below, on Claude Opus 5.6, therefore already runs with adaptive thinking:

```typescript
const stream = client.messages.stream({
  model: "claude-opus-5-6",
  max_tokens: 64000,
  messages: [{ role: "user", content: "Scale a 4-serving risotto to 30 servings" }],
});
```

One reason to add the parameter anyway is to see summaries of the reasoning. On these models thinking text is empty by default, and `thinking: { type: "adaptive", display: "summarized" }` opts in to it.